A game studio has an agent that writes level scripts, with a fast model consulting a stronger one for plans. The studio wants a firm upper bound on how much the stronger model may produce each time it is asked. In the Claude Messages API's advisor tool (beta header `advisor-tool-2026-03-01`), the executor does the task and the advisor gives guidance, and the tool definition takes an optional integer `max_tokens` for this purpose.

```json
{"type": "advisor_20260301", "name": "advisor", "model": "claude-opus-5-6", "max_tokens": 2048}
```

The number covers the advisor's whole output for one call, thinking and text added together, so the advice text doesn't have the allowance to itself. The smallest accepted value is 1024. Without the parameter, the limit is the advisor model's own output cap. Managed Agents offers no `max_tokens` option for its advisor, so this applies to the Messages API.